# Worked example: moving a return window into a tool

Suppose a support subagent's prompt forbids creating a return outside a 30-day window, and the subagent is being folded into the main agent with Anthropic's single-agent-loop-kit, which turns a subagent into a skill plus tools. The rule is a hard limit, so the kit puts it in the tool that creates returns.

**The precondition lives in the tool.** The kit's principle is that if tool B needs tool A's result, B checks for it and returns a message the agent can act on, rather than trusting the agent to remember the order of operations. The kit's sample message fits this case:

> "No return was created. The order was delivered 52 days ago and the window is 30 days."

**The skill still mentions the rule.** Enforcement has moved, but the skill can explain the window, which lets the agent explain the refusal to the customer.

**The tool is marked as one that changes something.** Creating a return is such an action, and the mark lets the harness put an approval step in front of it. The code that executes the main agent's tool calls should also accept only the tools it was given, and never hand an arbitrary tool name through to a shared backend.

**The rule is proved by a direct call.** The developer calls the tool with an order delivered 52 days ago, checks that it refuses, and saves that call as a unit test. The kit says the eval cannot show this. A task might pass only because the model never tried to create the late return, and such a pass says nothing about how the tool would have responded.